A background thread in a parking-garage help bot fetches identity tokens and swaps them into a global variable. The developer wants the Claude client to ask for a token itself.

The Anthropic Python SDK does that for Workload Identity Federation with Idira Secure Workload Access (SWA). Pass a token provider, a function returning the JWT-SVID (SWA's short-lived identity JWT), through the client's `credentials` argument:

```python
import os
import anthropic
from anthropic import WorkloadIdentityCredentials
from spiffe import JwtSource  # pip install spiffe

jwt_source = JwtSource()


def fetch_jwt_svid() -> str:
    svid = jwt_source.fetch_svid(audience={"https://api.anthropic.com"})
    return svid.token


client = anthropic.Anthropic(
    credentials=WorkloadIdentityCredentials(
        identity_token_provider=fetch_jwt_svid,
        federation_rule_id=os.environ["ANTHROPIC_FEDERATION_RULE_ID"],
        organization_id=os.environ["ANTHROPIC_ORGANIZATION_ID"],
        service_account_id=os.environ["ANTHROPIC_SERVICE_ACCOUNT_ID"],
        workspace_id=os.environ.get("ANTHROPIC_WORKSPACE_ID"),
    ),
)
```

The function goes in uncalled, as `identity_token_provider`. The SDK invokes it each time it needs a new access token, which makes the thread unnecessary. `JwtSource`, from the third-party `spiffe` package, connects to the SWA Agent socket at `SPIFFE_ENDPOINT_SOCKET`.